If Claude Tag declines a Slack task that relies on a member's personal connectors (those set up in the member's own account), the thread's model isn't necessarily the reason. Such tasks pass through checks that run on one particular model no matter what the thread uses, and Claude turns the tasks down while that model is off. Enterprise plan admins avoid this by leaving Claude Opus 5 enabled under **Model access** on the **Models** page.